"Is there a surcharge if the API switches models for us?" The question comes from the owner of a two-person shop that sells a gardening Q&A widget built on `claude-sonnet-5-6`. He has left a blank line in his budget spreadsheet for a retry fee.

That line can be deleted. Server-side fallback, the Claude API beta feature that retries a refused request on another model (header `server-side-fallback-2026-07-01`), carries no extra charge. Billing works per attempt, where an attempt is one model's try at the request. Each attempt is priced at the model prices of whichever model ran it. If `claude-sonnet-5-6` runs a billed attempt, its own rates apply to that attempt, and if a different model then answers, the second attempt uses that other model's rates. His spreadsheet needs the price of every model that might run, and nothing on top.